**Q: So the prompt from a Playground concept map asks Claude to explain every concept and every arrow on the canvas?**

No, it is narrower than that. The concept-map template of the playground skill, in Anthropic's Playground plugin (anthropics/claude-plugins-official), sets two limits on the generated prompt. First, it includes only the edges that the user drew. Second, the explanation request mentions only the concepts that the user marked as fuzzy or unknown. The markings come from the knowledge level on each node, which cycles through Know → Fuzzy → Unknown. A concept marked Know is listed among the things that you already understand, but it is not among the concepts that the prompt asks to have explained.